# Worked example: summarizing a long conversation with `compaction`

An application built on the beta Messages API holds a trip-planning chat that has grown long, and it wants to replace the history with a summary. The `compaction` parameter does this on request.

**Step 1: send the compaction request.** The application posts the conversation to `POST /v1/messages` and adds this parameter to the body:

```json
{
  "compaction": {
    "type": "summarize",
    "instructions": "Summarize the conversation. Keep all dates, cities and bookings."
  }
}
```

With `compaction` set, the call becomes a compaction request. The optional `instructions` string replaces the server's default summarization prompt for this one request, so it has to work as a complete prompt. It may run to 16384 characters. A value that is empty or only whitespace is treated as absent. The body must not also contain `context_management`, because the two parameters cannot be combined.

**Step 2: read the response.** It holds only a `compaction` block, and `stop_reason` is `"compaction"`. The call does not produce a conversational reply.

**Step 3: continue the chat.** Later requests put that block first in `messages`, in place of the messages it summarizes, and new turns come after it.

**A measurement trap.** The developer tries to preview the savings by sending the step 1 body to `POST /v1/messages/count_tokens`. That endpoint accepts `compaction` and ignores it, so the number it returns describes the conversation in `messages` exactly as sent, not the summarized version.